While preparing a walkthrough for new staff, a software trainer notices that a few tool names in Claude's NetSuite connection are written differently from the others, and she wants to group them correctly. The NetSuite listing in the Claude marketplace ends its list of 17 tools with three app tools:

```
ns_selector_app
ns_report_filters_app
ns_prompt_library_app
```

They share the `ns_` prefix with the rest, but each is written in lowercase words joined by underscores and ends in `_app`. The other 14 names, such as `ns_runReport`, use capital letters to mark words. Her handout can therefore put selector, report filters and prompt library under one heading for apps. The listing gives these three names and does not describe how the apps work.